Duplicate an asset and Delete asset items are Zoom Contact Center asset library APIs. In the classic OAuth scopes reference of the Zoom plugin for Claude (anthropics/knowledge-work-plugins), they sit with the create, update and delete APIs for assets and asset categories under `contact_center_asset_library:write:admin`. Getting and listing assets and asset categories is handled by the viewing scope, `contact_center_asset_library:read:admin`.